**Handover note: you now own our webhook-driven agent worker**

Hi Priya,

Our Claude Managed Agents sessions (a beta feature, header `managed-agents-2026-04-01`) execute their tool calls on a host we run. No process polls all day. A Python handler, modeled on Anthropic's sample, wakes when a webhook arrives. The `ant` CLI worker can't be triggered this way, which is why we use the SDK.

If you ever rebuild it, there are three pieces, in this order:

1. In the Claude Console, define a webhook endpoint that listens for `session.status_run_started`. Anthropic must be able to reach that endpoint.
2. On the handler host, export the webhook signing key next to the environment ID and environment key.
3. Deploy the handler, which starts the worker whenever that event comes in.

```bash
export ANTHROPIC_WEBHOOK_SIGNING_KEY="whsec_..."
```

Two host details are easy to miss on a fresh machine. The handler has the line `import standardwebhooks`, and that module is installed by the `anthropic[webhooks]` extra, so keep the extra in our dependency list. The worker's working directory is `/workspace`; create it and grant the handler's user write access before launching the handler.

Please also remember what this design doesn't give us. All claimed work items execute inside a single process, and items from different webhook deliveries overlap in time. Those sessions see the same filesystem, `/workspace` and `/mnt/memory` included. If two of our agents' sessions ever attach the same memory store, they need to be isolated first. Running one sandbox per session is the pattern for stronger isolation, such as a fresh filesystem.

Marek